**How to manage a deployment through the Claude API beta**

Deployments are a top-level resource in the Claude API beta, found at `/v1/deployments`. Their runs are a second top-level resource, found at `/v1/deployment_runs`. In each step, replace a name in braces with the ID of the object.

1. Create the deployment.

```
POST /v1/deployments
```

2. Check it by listing deployments or by fetching it with its ID.

```
GET /v1/deployments
GET /v1/deployments/{deployment_id}
```

3. Change it when needed. Update Deployment uses `POST` on the same path that `GET` reads from.

```
POST /v1/deployments/{deployment_id}
```

4. Run it immediately with the endpoint named Run Deployment Now.

```
POST /v1/deployments/{deployment_id}/run
```

5. Look at runs. These paths do not start with `/v1/deployments/{deployment_id}`. The first call lists deployment runs, and the second gets a single run by its `{deployment_run_id}`.

```
GET /v1/deployment_runs
GET /v1/deployment_runs/{deployment_run_id}
```

6. Pause the deployment, and unpause it later. Each action has its own subpath.

```
POST /v1/deployments/{deployment_id}/pause
POST /v1/deployments/{deployment_id}/unpause
```

7. Archive the deployment.

```
POST /v1/deployments/{deployment_id}/archive
```

Every call in these steps that acts on a deployment (create, update, run, pause, unpause and archive) uses `POST`, and every call that reads a deployment or a run uses `GET`.